Suppose every turn fails on self-hosted Claude Managed Agents under Docker Compose, or readiness doesn't leave `degraded`, and the stack wasn't started from a shell with `ANTHROPIC_BASE_URL` pointing at the server's own `http://127.0.0.1:8400`. The next source of information is the server's log, which reveals the failure. The server runs as `cma-server` in the Compose stack, so the command is:

```bash
docker compose logs -f cma-server
```